Filling in only the first of two storage fields leads to a failed save. Suppose you choose your bucket under **Sealed Safety Data storage** while turning on the beta Enterprise Frontier Safeguards (EFS) on Claude Models on Google Cloud (Anthropic managed), and leave the other field without one. The fix is to choose the identical bucket there too, knowing that the saved value can't be cleared while the workspace remains on EFS. That second field is **Safety Case and Transcript storage**.